**Schema notes for storing Claude Code Analytics API data in a warehouse**

A table that holds output from `/v1/organizations/usage_report/claude_code` has to match the grain of the API's records.

**Primary key.** Date plus actor isn't unique. An actor, meaning a user or an API key, can have several records on one day, because the API emits a record for each combination of four values. The key must include all of them:

- `terminal_type`
- `customer_type`
- `subscription_type`
- `is_remote`

With date and actor alone as the key, a user's remote-session record could overwrite the same user's local-session record. Daily totals per actor come from adding up that actor's records.

**Measures.** Plan columns for sessions, lines of code added, lines removed, commits and pull requests created using Claude Code. Tool metrics show acceptance and rejection for Edit, MultiEdit, Write and NotebookEdit. Token usage and estimated cost are broken down by Claude model, which suits a child table with one row per model.

**Loading a whole day.** Large result sets are split by stable, cursor-based pagination. A response's `next_page` field holds an opaque cursor, which the loader passes back unchanged as `page` while repeating the same `starting_at`:

```text
?starting_at=2025-09-08&limit=20
?starting_at=2025-09-08&page=page_MjAyNS0wNS0xNFQwMDowMDowMFo=
```

The loader shouldn't parse or construct cursor values.

**Scheduling.** Metrics appear with up to a 1-hour delay for consistency. A load that starts right at the end of a UTC day can miss that day's latest activity, so start it an hour or more later.